`stop_reason` and `terminal_reason` are the two values to check, in that order, on a `ResultError` caught from `query()` in the Python Agent SDK (0.2.140 or later). The `subtype` alone does not separate the cases, because a model refusal and a failed final API request both usually arrive with subtype `"success"`. A `stop_reason` of `"refusal"` is read from `e.data`, while `terminal_reason` is an attribute of the exception.

```python
from claude_agent_sdk import query, ResultError


async def main():
    try:
        async for message in query(prompt="Hello"):
            print(message)
    except ResultError as e:
        if e.data.get("stop_reason") == "refusal":
            print(f"Model declined to respond: {e}")
        elif e.terminal_reason == "api_error":
            print(f"API request failed: {e}")
        else:
            print(e.terminal_reason or e.subtype)
```